Users of a note-taking app keep telling its product manager that they wait too long for the recap after a call ends. Before proposing a change of AI provider, he looks for evidence that a quicker recap has made customers happier elsewhere.

The Claude case study on tl;dv, a meeting intelligence platform, describes that outcome. After tl;dv integrated Claude, its users experienced a 50% increase in summary generation speed, so they reached key meeting insights sooner than before. The case study calls this the "time to aha moment" and says its rapid pace significantly boosted customer satisfaction. It describes the impact on tl;dv's product as immediate. The 50% figure concerns the speed of generating meeting summaries at tl;dv, and the link to satisfaction is the case study's own claim.